When Claude Desktop on 3P asks a user to type a short code at microsoft.com/devicelogin while signing in to Microsoft Foundry, the Entra ID app registration behind that sign-in needs **Allow public client flows** turned on. Administrators should check this setting whenever they have not chosen another sign-in method. The code prompt belongs to the device-code flow, which runs when `inferenceFoundryAuthFlow` is empty or set to `device-code`.